A school librarian wants to have several small apps made, including a reading-challenge tracker and a book request form. He would like to watch each one take shape, check it as it changes, and keep track of all of them without leaving his conversation with Claude.

The Caffeine connector covers these needs. Caffeine is an AI app builder, and its listing calls Claude "your hands-on build partner" when the connector is in use. With it, Claude can create an app from a prompt, refine it by conversation, follow live build sessions, preview each draft, and manage every project in one place. The librarian could describe the tracker, have Claude follow the build, look at the draft preview, and ask for changes. Both apps would then sit among the projects Claude manages through the connector.